Priya runs a small online bookshop and wants two things on her site: a box that writes a one-off blurb for a title, and a chat window where shoppers can go back and forth about what to read next. She assumed these would need two different services.

Both jobs fit the Claude Messages API. A call to `POST /v1/messages` carries a structured list of input messages with text content, image content or both, and the model generates the next message in the conversation. The blurb is a single query, so one `user` message is enough:

```json
[{"role": "user", "content": "Write a two-sentence blurb for a mystery set in a lighthouse."}]
```

The chat window is a multi-turn conversation, and the Messages API handles these statelessly. Priya's server specifies the prior `user` and `assistant` turns in the `messages` parameter when it asks for each new reply.